Kenji supports a video studio whose laptops are always short on storage. Before moving Claude Desktop to the Enterprise Admin Console, he wants to know whether editors' old sessions get moved or duplicated, and whether they must sit and wait for it.

With automatic import on, Claude Desktop 5.11492.0 or later migrates users' work into the organization in the background. It copies rather than moves: the originals stay in place, so migrated sessions take up disk space a second time. Kenji should account for that extra space, since attached files that a nearly full disk has no room for aren't migrated. He should also update devices to 5.11492.0 or later before users sign in, because earlier releases migrate fewer items and a later update recovers few or none of them.